**Share chats and Share cloud sessions**

Share chats and Share cloud sessions are two settings in Organization settings on Claude Enterprise plans. In the new unified Claude experience (Chat and Cowork unified), a conversation begins as a chat and may continue in a cloud sandbox for agentic work. Once a conversation has used its sandbox, it can be shared only when both settings are on. The more restrictive of the two applies.